`claude_plugin_downloaded`, the Claude Compliance API activity for a plugin archive fetched to install or update a plugin, has three exclusions. Re-syncs are not recorded. Fetches that only display the plugin's files in the browser are not recorded either. And when a member enabled a plugin in Claude, `GET /v1/compliance/activities` already shows `claude_plugin_enabled`, so a client's later background-sync delivery of that plugin is not logged again.